**Click a card or type your own reply**

Suppose Claude offers four brand vibe options as cards with rendered mockups. A user who likes one clicks it; a user who finds that none fit writes a free-text answer instead. What goes from the browser to the Node.js server afterward is the label, which the server uses to complete Claude's `AskUserQuestion` tool call so that the Claude Agent SDK run can proceed. This is the answering step of the round trip in Anthropic's TypeScript sample, the AskUserQuestion HTML previews demo.